**The handoff in breakdown-to-next-report**

The breakdown-to-next-report skill, part of the Claude for Manufacturing plugin in the anthropics/claude-plugins-official repository, chains two other skills: `breakdown-diagnosis` and then `daily-production-report`. The first emits a downtime record in exactly the shape the second consumes, and no transformation step sits between them. That shape is defined in a shared contract file:

```
../../shared/contracts/downtime-record.md
```

The skill describes this handoff as "the chain's whole risk," and its list of reference files calls the contract "the shape that must not be transformed."